**Briefing: "The thinking lever" at Code w/ Claude 2026**

"The thinking lever" is one of the sessions of Code w/ Claude 2026, an event held by Anthropic. Its subject is the amount of reasoning that Claude applies to a piece of work, and who decides that amount.

*Premise.* The session's description opens with a claim about developers who build with Claude. It says that adaptive thinking and effort controls hand them a decision that is new, and it puts that decision as a question: "how much should Claude reason for a given task?" The question is framed around the particular task at hand.

*Scope.* Three topics are named for the session:

1. Thinking budgets.
2. Effort levels.
3. The tradeoffs that come with the decision.

*The tradeoffs.* The description lists three quantities that are weighed against one another: cost, latency and quality. In ordinary usage, cost is what a request is charged, latency is the time spent waiting for a response, and quality is how good the result is.

*Where to find it.* The session has its own page on claude.com, at https://claude.com/code-with-claude/session/ldn-the-thinking-lever. That page carries the short description and offers a recording under the label "Watch recording".